Marisol runs a small bakery and wants the slides for her autumn menu launch to feel warm and welcoming without looking cheap. She has been browsing Anthropic's anthropics/skills repository on GitHub, a collection of skills, which are folders of instructions, scripts and resources that Claude loads to do specialized tasks better.

Inside the theme-factory skill she finds a theme that matches her brief: Golden Hour. Its file describes it as "A rich and warm autumnal palette that creates an inviting and sophisticated atmosphere." Those two qualities, inviting and sophisticated, are what she wanted for a neighborhood bakery with a seasonal menu.

The theme lives at `skills/theme-factory/themes/golden-hour.md` in the repository. Opening that file gives her the colors, the fonts and the list of uses that define Golden Hour.